# Questions and Answers on the Boundaries of Claude Code Action

*What is Claude Code Action, and what does it rest on?*

It is a general-purpose Claude Code action for GitHub pull requests (PRs) and issues, published in the repository anthropics/claude-code-action. Its foundation is a separate GitHub repository, `anthropics/claude-code-base-action`, on top of which the action is built.

*Can a comment on one PR send Claude to work in some other repository?*

The documentation says no. Claude's access covers the repository and the PR or issue context that triggered it, and nothing beyond that. "Execute Commands Outside Its Context" is one of the entries in the documentation's list of what Claude cannot do.

*Inside that context, may Claude run any shell command it likes?*

Every Bash command must clear a check first. It runs only if one of the user's allow rules covers it or if the safety review passes it. The documentation lists this limit as "Run Bash Commands Unchecked".

*Can Claude rebase a PR or merge one branch into another?*

Claude is instructed not to. The instruction names merging branches and rebasing, and it extends to any other git operation beyond pushing commits. The documentation words this limit as an instruction to Claude, whereas it words the Bash limit as a condition on whether a command runs and the context limit as a matter of what Claude has access to.